Priya maintains a Python assistant for a bicycle repair shop. Her code picks out the first function request in Claude's reply and ignores whatever follows, so when a customer asks about both a part and an appointment, one lookup never runs.

The Messages API supports parallel tool use, in which a single response holds several `tool_use` blocks, each one asking for a tool. Priya needs all of them, so she filters the response's content by block type:

```python
calls = [b for b in resp.content if b.type == "tool_use"]
```

Here `resp` is Claude's response, and `calls` becomes a list with one entry per tool call. Each entry has its own `id`, along with the tool's `name` and `input`. Collecting the full list matters because the API rejects a follow-up request in which some tool calls never received a result.